Oskar is choosing a speech-to-text engine for a market research firm that interviews shoppers over Zoom. Before he compares vendors, he needs to know what encodings the live sound can arrive in, so that he picks an engine able to read one of them.

The `zoom-rtms` skill in the partner-built Zoom plugin for Claude lists four audio formats for Zoom Realtime Media Streams (RTMS), the service that delivers live Zoom media to a developer's backend. They are PCM (L16), G.711, G.722, and Opus. The skill names transcription, voice analysis, and recording as use cases for RTMS audio.

Oskar's project falls under transcription. He checks each engine's accepted input against those four formats. For details on configuring media, the skill points to its Media Types reference at `references/media-types.md`.